Taped above the desk of a brewery's only developer is a note listing error codes. His Python tap-list writer asks Claude for beer descriptions, and he has been adding a branch for each failure he thinks deserves a second try.

The Anthropic Python SDK already repeats Claude API requests for a fixed set of failures:

- connection errors
- HTTP 408
- HTTP 409
- HTTP 429
- any status of 500 or above

Between attempts the SDK uses exponential backoff, meaning that the wait grows from one attempt to the next. Nothing has to be switched on: a client created with `anthropic.Anthropic()` makes 2 retries by default, and `max_retries` changes that number. Other statuses, such as 400, are not on the automatic list, so those are the cases that his own code still has to deal with.